**Our cleanup script logs the `id` field from the response whenever it deletes a Managed Agents session on Amazon Bedrock. That's still the right field, isn't it?**

Change it to `session_id`. In the `BetaManagedAgentsDeletedSession` object, which is the confirmation returned by the Claude API beta endpoint Delete Session (Amazon Bedrock), the `id` string is deprecated, and `session_id` is the field to use instead.

Your script may appear fine because `id` is still part of the object. In Anthropic's example response, `id` and `session_id` both hold `sesn_011CZkZAtmR3yMPDzynEDxu7`. The supported place to find the ID of the deleted session is `session_id`, so point the log line there.